**Q: A plugin's MCP config is always `.mcp.json` in the root folder, correct?**

Not always. According to the cowork-plugin-customizer skill in Anthropic's knowledge-work-plugins repository, `.mcp.json` at the plugin root is where the MCP config file lives unless `plugin.json` specifies a custom location. For that reason, the skill has Claude check `plugin.json` first and fall back to the root `.mcp.json` only when no custom location is given there. This matters in Phase 4 of the customization workflow, where Claude updates the config file after finding MCP connectors for the tools that were identified or changed while customizing the plugin.